At the very end of a port, a library author runs his freshly written comparison harness and every single scenario reports a mismatch. He starts suspecting the whole translation.

Anthropic's Claude Code Migration Kit saw this in Run 1, a Python → TypeScript port on 2026-06-10. Its run notes say the parity referee, which compared the port with the live Python original, shipped two comparator bugs and reported 12/12 false divergences before it could be trusted. The bugs were whitespace differences and JSON.stringify silently converting NaN/-Infinity to null.

All three of the kit's test runs built their judge inside Step 6, which the notes call the late-judge failure. `prompts/00b-judge-setup.md` exists to prevent it by building the judge before Step 1. That prompt was reconstructed from the accompanying blog post's stated method plus the Run 1 lesson, and no run has exercised it yet.